**Comparison: the starting problems and the reasons for choosing Claude**

Anthropic's enterprise AI transformation guide for retail describes what held three companies back before they deployed Claude, and for two of them it explains how the model was selected.

**Starting problems**

*Shopify*, the global e-commerce platform powering millions of merchants, had two. Small merchants and first-time entrepreneurs often could not resource dedicated specialists for marketing, analytics, inventory management and customer engagement. Shopify's own teams, meanwhile, needed to build tools faster without engineering resources becoming the bottleneck.

*L'Oréal*, the world's largest cosmetics and beauty company, had a data access problem spread over more than 150 countries and 37+ international brands. A custom dashboard had to be built for every ad-hoc question, which slowed decisions. Its Claude deployment targeted the way 44,000 employees access and analyze business data.

*Lotte Homeshopping*, a major Korean home shopping operator, saw product launches delayed. Communication between quality assurance teams and product partners was a bottleneck, and checking test reports, documentation and regulatory compliance, KC certification for the Korean market among them, consumed time.

**Selection of Claude**

Shopify compared multiple AI providers. It chose Claude for reasoning capabilities and for the balance between latency and quality, a balance the guide describes as critical when merchants interact in real time.

L'Oréal required AI that could handle math, coding and SQL generation while staying accurate enough to build user trust. It chose Claude through rigorous auto-evaluation testing, which the guide says demonstrated superiority across multiple use cases and particularly on complex analytical tasks.